An editor at a marketing agency reviews drafts from several freelance writers each week. Telling a writer that an article "feels thin" leads to arguments, so he wants feedback that comes as a score with reasons attached, tied to criteria that Google has written down.

Devkind's Search Quality Rater plugin, in the Claude plugin marketplace, is described as doing this. It evaluates content against Google's Search Quality Rater Guidelines and covers three kinds of rating from them: E-E-A-T, Page Quality, and Needs Met. According to its listing, the results come "with structured scoring and cited rationale", meaning that the scoring follows a structure and the reasoning behind it carries citations. For the editor, the scores give a common format across drafts, and the cited rationale gives him reasons to pass on to each writer.